A recycling hauler's tool server books a truck pickup, then calls an internal billing service. When billing rejects the call, the server passes that `401` straight back, and two trucks arrive at the same dumpster.

The caller is an agent in a self-hosted Claude Managed Agents deployment, holding a token obtained with a workload authorization grant. An MCP server in this setup handles authorization before it acts: it verifies or introspects the token and checks issuer, expiry, scope, and audience. A missing or invalid token gets `401`. A missing scope gets `403`.

Those status codes belong only to the time before a tool starts. Once the booking tool has started, the server reports any failure as a tool error. Otherwise the deployment can send the request again and the tool runs twice, as it did here. The billing rejection should come back as a tool error.